**`<folder>:<name>` for skills and commands in Claude Code**

`<folder>:<name>` is the form under which some skills and commands run after a change in Claude Code 2.1.361, released January 6, 2027. It applies to skills and commands that come from added folders and whose names look like the name of an MCP prompt. Such a skill or command runs with its folder, a colon, and then its name.